A Claude Tag admin on Enterprise can set a scope's guest setting to `Restrict` or `Channel only`, but `Full access` and `Inherit` are out of reach. So are pairing and disconnecting Slack workspaces, channel name rules along with their bundles, `Channels Claude can search`, `Who can tag Claude`, `Allow direct messages`, and the organization-wide on/off switch at the top of the Claude Tag page. Each of these changes has to go to an Owner of the Claude organization, whatever else has been delegated.